# Four wrong assumptions about the daily Security posture check

The check compares attestation activities from the Compliance API's Activity Feed, as stored in your SIEM (security information and event management system), with what the Security posture endpoint reports now. A placeholder is a record that stands in for what one source lacks.

**"A missing activity should be flagged the day it is noticed."** For row 10 of the decision table (attestation shown, activity missing) and row 11 (`status` `failed`, `current_value` `null`, no stored `control_failed` attestation), read the feed again first. Store and flag the placeholder only if nothing arrives within 15 days, which is how far the feed's daily re-read reaches. Row 10 counts those days from `attested_at`; row 11 counts them from the first run that shows the `status`.

**"The wait applies from the very beginning."** Your first run for an organization is the exception. A row 10 or row 11 mismatch on that run gets its placeholder immediately, and nobody reviews it.

**"No mismatches means no activities are missing."** One gap stays invisible. When the response leaves out an attestation on an automatic control, the check cannot find a missing activity for it. The response carries no sign of that attestation, or carries only the `status` `failed`, which looks like the status the automatic check gives.

**"An organization that keeps returning 404 is finished."** If it returned a 200 before and now returns a 404 on several runs in a row, bring in a person once. Whatever the cause, resolve its placeholders and unresolved mismatches with no review. The calls continue, and a later 200 reopens those items.